The email-sequence skill from Anthropic's Marketing plugin (knowledge-work-plugins repository) puts strategy ahead of writing: Claude is to define the sequence architecture before drafting any emails. Four parts make up that strategy. The narrative arc is the story told across all the emails. Journey mapping ties each email to a stage: awareness, consideration, decision, activation or expansion. Escalation logic covers how intensity, urgency or value builds on the previous email. The success definition names the action that signals the recipient should exit.